Two Messages API requests on Claude Platform can both complete successfully while only one of them ran with the safeguards you offer your customers. The difference lies in the credential, because each request goes through the workspace its credential acts on. If one credential points at the intended workspace and the other points at the wrong one, the second request can succeed with no Enterprise Frontier Safeguards (EFS) applied.